**Checking whether a listed group still exists**

A group returned by `GET /v1/organizations/claude_code/managed_settings/rbac_groups` may or may not still belong to the organization's RBAC Groups. Groups that remain are marked `active`, and those that no longer belong are marked `deleted`. When the check is not possible at the moment, the mark is `unknown`. The value sits in the `type` property of the `rbac_group_status` object, for example:

```json
"rbac_group_status": { "type": "deleted" }
```

The Claude Code Managed Settings API is a beta offered to Claude Enterprise organizations only.